**Annotated trace: one Claude progress update in a streaming response**

The events below come from a Claude API stream for Claude Opus 5.6 with `display: "updates"` and the `thinking-display-updates-2026-08-18` beta. They carry a progress update (beta), a note that Claude writes before a tool call.

```sse
event: content_block_start
data: {"type":"content_block_start","index":1,"content_block":{"type":"thinking","thinking":"","signature":""}}

event: content_block_delta
data: {"type":"content_block_delta","index":1,"delta":{"type":"thinking_delta","thinking":"Tokens in auth.py last an hour. Checking whether session.py refreshes them."}}

event: content_block_delta
data: {"type":"content_block_delta","index":1,"delta":{"type":"signature_delta","signature":"Es8CCkYICxIM..."}}

event: content_block_stop
data: {"type":"content_block_stop","index":1}

event: content_block_start
data: {"type":"content_block_start","index":2,"content_block":{"type":"tool_use","id":"toolu_01A09q90qw90lq917835lq9","name":"read_file","input":{}}}
```

At the first event, the client knows only that a `thinking` block has opened with empty fields. It may wait several seconds before an update arrives, which is normal.

The second event settles the question. Under `"updates"`, a block counts as an update as soon as one of its deltas contains text, so the client can begin displaying it here.

Next comes the `signature_delta`. An update is a separate `thinking` block with a signature of its own.

Block 2 opens only after block 1 has closed. An update directly precedes the `tool_use` or `server_tool_use` block it introduces, and it follows any reasoning block.

The rule applied at the second event depends on the `display` value. With `"summarized"`, updates have text too, but nothing separates them from reasoning, so a delta with text proves nothing. With `"titles"`, an update block holds one thinking title at most.